**Q: TRY is a marketing group, so I assume its developers and technical people don't get much out of Claude. True?**

That assumption is mistaken. Anthropic's case study on TRY, the Norwegian advertising and marketing group, lists digital and technical applications among its uses of Claude Enterprise: code debugging and optimization, creating technical documentation, UX writing and digital content, and data analysis and visualization narratives. TRY also relies on Claude for knowledge management. That work covers building internal knowledge libraries, developing training material, documenting and improving processes, and synthesizing and sharing research.